**Adding examples did not always raise the Text to SQL pass rate**

Few-shot prompting, meaning examples added to the prompt, dropped Claude 3 Haiku from 83.3% to 77.8% in one recorded natural-language-to-SQL test, while it lifted Claude 3.5 Sonnet from 88.9% to 94.4%. Combining chain-of-thought reasoning with the examples brought Claude 3 Haiku to 88.9% and Claude 3.5 Sonnet to 100%. Adding RAG (schema retrieval) on top left both scores unchanged. These hardcoded results on older models come from the Promptfoo run in "Text to SQL with Claude," a Claude Cookbook guide dated September 23, 2024, and must be regenerated for current models.